A subtitle-editing tool runs `claude-opus-5-6` on Microsoft Foundry and switches tools on and off between turns. A new customer wants it on Amazon Bedrock, and the developer wonders whether the hard-coded header value carries over.

It does not. Mid-conversation tool changes, a Messages API beta, are enabled by one of two headers with different reach. `inline-tools-2026-09-15` works on the Claude API, Claude Platform on AWS, Claude Models on Google Cloud (Anthropic managed) and Microsoft Foundry, but not on Amazon Bedrock or the Google managed offering. `mid-conversation-tool-changes-2026-07-01` covers all six: those four plus Amazon Bedrock and Claude Models on Google Cloud (Google managed).

The header should therefore be chosen per platform. Where both are accepted, as on Foundry, send `inline-tools-2026-09-15`. The Bedrock deployment sends `mid-conversation-tool-changes-2026-07-01`.